A platform engineer is puzzled. Her plugin collection points to two plugins kept elsewhere, one in a private GitHub project and one on a different Git host. The check says the first was not found, although she can open it in her browser, and gives no verdict on the second.

This is how Validate Plugin Marketplace Archive, part of the Plugins API for Claude Enterprise organizations, treats plugin sources outside the uploaded marketplace `.zip`. It fetches them from GitHub anonymously, so a private source appears in the report as not found or as needing a GitHub sign-in. A source on any host other than GitHub is not fetched during validation at all. The report notes that such a source will be checked when the marketplace actually synchronizes into claude.ai, so her second plugin remains untested until then.